A consultant must compare a dozen codebases fairly and needs to know what is measured for each. Portfolio mode of the `modernize-assess` command, in the code-modernization plugin for Claude Code, gathers the same row per system:

- Source lines of code (SLOC) and dominant language, from `cloc --csv`, else `scc`, else `find` + `wc -l`.
- File count.
- Complexity, measured one way for every system: `scc`'s per-file complexity summed and divided by KSLOC (thousands of lines), plus the most complex single file. Without `scc`, decision keywords are counted the same way everywhere.
- Dependency freshness, meaning the age or pinned-version count of the manifest.
- Documentation coverage, which counts source files whose opening comment describes the file rather than just a license, and notes whether architecture docs are present.
- The COCOMO index, a relative size measure used for ranking.